**Q: I only typed one short prompt in Claude Code, so what's eating my context while Claude works on the fix?**

Most of the growth comes from what Claude does after your prompt. Three sources to know about:

1. **File reads.** Every file Claude reads adds to the context window.
2. **Path-scoped rules.** These are rules with `paths:` frontmatter, and they load automatically alongside the files they match.
3. **Hook output.** A PostToolUse hook can fire after each edit, and its output enters context. A Prettier hook is a typical case.

In Anthropic's illustrative session, the prompt was 45 tokens, while reading `src/api/auth.ts` cost 2,400, the `api-conventions.md` rule 380, and one Prettier hook output 120. Those counts are examples only, and yours will depend on your file lengths.